`core_metrics` groups five numbers inside each Claude Code Analytics API record. `num_sessions` counts distinct Claude Code sessions initiated by the actor (the user or API key). `lines_of_code.added` and `lines_of_code.removed` are totals across all files. `commits_by_claude_code` counts git commits made through Claude Code's commit functionality, and `pull_requests_by_claude_code` counts pull requests made through its PR functionality.

```json
"core_metrics": {
  "num_sessions": 5,
  "lines_of_code": { "added": 1543, "removed": 892 },
  "commits_by_claude_code": 12,
  "pull_requests_by_claude_code": 2
}
```